**A Claude token count addressed by project and workspace**

When a Claude token-counting request carries both a Google Cloud project and a workspace ID inside its URL path, it is aimed at Claude on Google Cloud through the Anthropic managed route. In shell form the two values come from `$ANTHROPIC_GOOGLE_CLOUD_PROJECT` and `$ANTHROPIC_GOOGLE_CLOUD_WORKSPACE_ID`, and the request is sent with POST:

```
POST https://claude.googleapis.com/v1/projects/$ANTHROPIC_GOOGLE_CLOUD_PROJECT/locations/global/workspaces/$ANTHROPIC_GOOGLE_CLOUD_WORKSPACE_ID/invoke/v1/messages/count_tokens
```

This is the Token Count API endpoint for Google Cloud (Anthropic managed). It measures input tokens, and no Message is created.